# Troubleshooting: a Claude for M365 prompt or span is missing from the collector

**Symptom.** A user sent a prompt in Claude for Excel, PowerPoint, Word, or Outlook, and the organization's custom OpenTelemetry collector shows no prompt, or only part of the turn.

**Check 1: Is the turn still running?** The add-in sends a span only when that span ends. The prompt lives on `agent.query`, the turn's root span, which stays open until Claude finishes, the user presses Stop, an error ends the turn, or the user starts a new chat. Until one of those happens, a missing prompt is expected.

**Check 2: Did the task pane close or reload mid-turn?** The add-in then ends the open spans with an error status and sends them, starting with the prompt's span. This delivery is best effort, and it has three gaps:

- Some Office apps close the pane without notifying the add-in, and nothing is sent.
- Browsers cap the requests sent as a pane closes at 64 KB in total. Any span or log record that does not fit is not sent. If you raised the attribute size cap, one prompt can exceed the limit by itself.
- Two kinds of span are not ended and so never leave: the `agent.subagent_stream` span of a model call that a tool makes, and the `file.upload` span of an upload in progress.

**Check 3: Is a tool span present without `tool.success`?** The pane closed while that tool was still running. The add-in tried to send the span, and neither the span nor its log record has `tool.success`. A tool input is recorded when the tool starts and sent when the tool's span ends, which also explains why inputs appear for changes that a user declined or drafts that were never sent.